Two is the maximum number of charts on a Claude for Legal dashboard, and a single chart is also allowed. The reasoning is about readability: five charts would turn a dashboard into a report, which is harder to read than the table the dashboard already contains. Anthropic sets this limit in `references/dashboard-template.md`, the dashboard template in its claude-for-legal GitHub repository.